**Where end customer traffic belongs**

Your team's internal Claude usage and your customers' usage shouldn't run through the same organization once you provide those customers with Enterprise Frontier Safeguards (EFS). Every one of these customers, known as end customers, is served from a second organization kept apart from the internal one, and its name is the external organization. If you build on Amazon Bedrock, a separate account fills this role. With Claude Models on Google Cloud (Google managed), a separate project does.